# Briefing: Deleting a Tool Setting on a Bedrock Agent

**Subject:** two attributes of `anthropic_beta_bedrock_agent`, the Anthropic Terraform provider's resource for a Managed Agents agent on Amazon Bedrock, whose removal does not simply restore the default. The provider is in public beta.

**First attribute: `tools.agent_toolset_20260401.default_config.enabled`.** This optional Boolean determines whether tools are enabled and available to Claude by default. Left unspecified, it defaults to true. Removing it from a configuration, however, keeps the current value. An agent that was applied with `enabled = false` therefore holds false after the line is deleted. Editing or moving the list entry can reset it.

Its sibling in `default_config` is `permission_policy`, the default policy for tools, which governs whether tool calls are auto-approved or require confirmation. That attribute takes the optional nested attributes `always_allow`, `always_ask` and `auto`.

**Second attribute: `tools.custom.permission_policy`.** This is the policy of a custom tool, which the server evaluates for each call and which defaults to `always_allow`. The provider's documentation gives a general rule and an exception. In general, removing the policy resets it to the default. Amazon Bedrock is the exception, and it is the platform this resource targets. There, removal keeps the current value, while editing or moving the list entry can reset it.

**What this means for a change.** Consider a custom tool configured like this:

```terraform
permission_policy = { always_ask = {} }
```

Deleting that line on Bedrock leaves `always_ask` in place, but a later edit or move of the list entry can reset the policy. Writing the intended value explicitly avoids depending on either behavior.